Years ago, Dana wrote a public gardening blog under her real name. Now her employer uses the Anthropic API, and she wonders aloud to a colleague whether Anthropic goes looking for material about individuals like her when it trains Claude.

Anthropic states that it does not actively set out to use personal data to train its models. Publicly available information on the Internet is one source of its training data, though, and a large amount of Internet data relates to people. For that reason the training data may incidentally include personal data. The accurate answer for Dana has two halves: personal information is not something Anthropic seeks out, but Anthropic does not claim its training data is free of it. Anthropic's Privacy Policy explains the rights she has over such data, including with respect to training, though those rights are limited.